The head of a help desk at an online furniture shop sees the same questions arrive every day about returns and assembly. The answers already exist in the company's help articles, and she asks her engineer for an example of an assistant that can draw on them.

The Customer Support Agent quickstart in Claude Quickstarts (GitHub repository anthropics/claude-quickstarts) is a starting point for that request. It is a customer support agent powered by Claude, and it demonstrates how Claude's natural language understanding and generation can be used to create an AI-assisted customer support system. The system has access to a knowledge base, which is the part that matches her help articles. Her engineer needs a Claude API key to use the project and can then customize it.